"Always allow" is a permission mode for Claude's saved logins, which are in beta and rolling out gradually on Pro, Max, and Ultra plans in the US. It lets Claude sign in and act on your behalf on that one site without confirming with you first. The password is encrypted with a key Anthropic holds, and Claude can keep using the stored login if you lose your passkey. Use this mode only for sites where you're comfortable with this level of autonomy.